A technology reporter on deadline is fact-checking a paragraph about an AI slide-making app. He has to confirm when it launched, how it first spread and what people used it for.

The app is Gamma, an AI-powered presentation platform, and Anthropic's customer story about the company covers all three points. Gamma launched its app in March 2023 with a video that quickly went viral. Co-founder Jon Noronha said, "Ever since then, it's been a runaway train." Users immediately loved Gamma for two main use cases. The first was generating presentations from scratch, and the second was iterating on slide content and design. The launch worked, in the story's telling, because generative AI supplied the hook that the earlier product had lacked: a reason for people to leave a tool they already knew.